A video-editing studio's developer writes six methods so that `claude-opus-5-6` can start renders in a desktop editor. He searches for a switch to turn each method on, and for somewhere to list allowed web addresses and folders.

He is subclassing `BetaAbstractComputerToolset20260801`, the beta class for the computer use tool in the Claude Python and TypeScript SDKs. No switch is needed: every tool he implements is on by default, and any tool he leaves unimplemented is sent to the API as disabled. The lists he wants don't exist on this class. URL policy, file policy, and state report are browser-only options.

The class does take `configs`, `confirm`, and `tool_configs` (`toolConfigs` in TypeScript), passed the same way as for the browser toolset class. `configs` carries the per-tool settings, and `confirm` is the approval callback.